**Q: Read-only directory. Does the Claude orchestration mode example crash when it can't save its results file?**

It keeps going. The Python example for the Claude API saves subagent results to a JSON journal so reruns can resume, but it treats that file as optional on both sides. A failed write is caught and logged, and the caller still receives the freshly computed result:

```python
except OSError as error:
    print(f"[journal] write failed: {error}", file=sys.stderr)
return result
```

Reading is forgiving too. When the file can't be opened or holds invalid JSON, the loader acts as though the journal were empty:

```python
def _load_journal() -> dict:
    try:
        with open(JOURNAL_PATH) as file:
            return json.load(file) or {}
    except (OSError, json.JSONDecodeError):
        return {}
```

What you lose is the saved entry: a result that was never recorded gets recomputed on the next run.